**Confirming a push notification change made in Claude Code**

The Claude mobile app is the place to verify that a push notification setting changed in Claude Code reached your account. Look at the setting there and see whether it matches what you chose. This check is the response to one particular Claude Code warning that can follow such a change, recognizable by the words `may not be saved to your account`.